The runner in a `/claude-api build-eval` eval is the script that runs the Claude app against each input, and it owes the report builder two outputs per variant. One is `results.jsonl`, which carries per-case scores, perf (performance) figures and tags. The other is the set of `traces/<id>_rep<k>.json` files, each a transcript of one case. While the eval has only a `baseline` variant, these two cover everything that the report's per-variant contract asks for.